`https://platform.claude.com/docs/en/manage-claude/wif-admin-api.md` is the address of the WIF Admin API documentation on Claude Platform. This API is how service accounts, federation issuers and federation rules are managed. It is grouped with the Admin API under organization management, next to workspace management and the Rate Limits API, and it handles those three resource types.